Claude Tag read-only mode doesn't protect every value written through the Claude Tag API (beta, Claude Enterprise organizations only). When the mode allows a manual change in claude.ai or Slack, that change can replace what the API set, because the later change wins. Reply mode (`reply_mode`) is one setting that people can still change. With read-only mode off, people can replace any setting or any Claude Tag Bundle attachment.